HTTP 413 with the error `request_too_large` might come back from the Message Batches API when the total size of a batch request goes over 256 MB. Verifying the size is therefore one of the checks for a batch that behaves unexpectedly. Two others are confirming that every request in the batch names a model supported for batches, and confirming that the batch has not been canceled.